While building an internal dashboard, a developer at a logistics company pulls a Claude spending cap and sees "50000". His first draft displays fifty thousand dollars, and a colleague asks why the cap is so large. The figure comes from the `amount` field of a `SpendLimit` object, the configured cap on metered spend in the Claude platform's organization API. That field is a non-negative integer decimal string in the minor unit of the limit's `currency`. For USD the minor unit is cents, so "50000" is $500.00.

```json
{
  "amount": "50000",
  "currency": "USD"
}
```

The dashboard also has to handle `null`. A `null` amount means that no numeric cap is configured at that scope. Whether a limit applies is then shown by the effective report, available at `GET /v1/organizations/spend_limits/effective`.